`print_sentiment_scores` is the custom tool that the Claude Cookbook's JSON extraction recipe (April 3, 2024, Python) defines for sentiment analysis. Its `input_schema` is an object with three `number` properties, all required: `positive_score`, `negative_score` and `neutral_score`. Each property's `description` states the 0.0 to 1.0 range.

```python
tools = [{
    "name": "print_sentiment_scores",
    "description": "Prints the sentiment scores of a given text.",
    "input_schema": {
        "type": "object",
        "properties": {
            "positive_score": {"type": "number", "description": "The positive sentiment score, ranging from 0.0 to 1.0."},
            "negative_score": {"type": "number", "description": "The negative sentiment score, ranging from 0.0 to 1.0."},
            "neutral_score": {"type": "number", "description": "The neutral sentiment score, ranging from 0.0 to 1.0."},
        },
        "required": ["positive_score", "negative_score", "neutral_score"],
    },
}]
```